**Ticket: make the eval's scores and performance figures legible**

*Scope:* an eval built with `/claude-api build-eval`, viewed in the claude-api skill's full viewer (built by `build-report.mjs`). The runner is the script that executes the app on each input and records a `grade`.

*Observed:* the Eval table shows dashes where scores belong, the cost column is all `$0.000`, and reviewers cannot tell what one of the metrics measures.

*Acceptance criteria:*

1. **Scores.** Opening one passing case and one failing case in the Eval table shows a number in every declared metric column. Dashes mean that `grade` is not a `{metric_id: number}` dict, so the runner must emit that form.
2. **Perf columns.** Each one carries a non-trivial value. A column made up of `$0.000` or `0` indicates a field the runner never emitted, and the runner must start emitting it.
3. **Axis ticks.** The Summary chart's y-axis shows short, readable numbers. Something like `6.838607594936709` reveals a missing formatter.
4. **Direction.** Latency, cost and error rate are better when lower, and both the Summary chart and the colour scale convey that. If they suggest that higher is better, a reviewer's first impression comes out backwards.
5. **Names.** The metric panel above the Eval table needs no spoken explanation. Any cryptic metric id receives a `label`.

*Where to work:* `_state.json` and the runner's `grade` output. Rebuild the report after the edits, then open it and verify each criterion.

*Note for teammates on the lite report:* the `grade` defect in criterion 1 appears there as a blank column. A blank lite column has a second possible cause, which is that every rep (repeated run of a case) had a non-ok `status`.